**Q: I keep hunting for a separate "sandbox API" on Claude Platform and can't find one. Which API gives my agent a hosted container, and does it only work with certain models?**

Cloud sandboxes come through the Managed Agents API. You create an environment with `type: cloud` and reference its ID when starting a session. The Managed Agents API has beta status, and its availability listing reads "All models" for the Claude API, Claude Platform on AWS, and Claude Models on Google Cloud (Anthropic managed). It requires the beta header `managed-agents-2026-04-01`. In the Python SDK the calls sit under `client.beta`, where `agent` is an agent you created earlier:

```python
environment = client.beta.environments.create(
    name="python-dev",
    config={
        "type": "cloud",
        "networking": {"type": "limited", "allow_package_managers": True},
    },
)

session = client.beta.sessions.create(
    agent=agent.id,
    environment_id=environment.id,
)
```